**Q: How is FRONTEND_AESTHETICS_GUIDE.md organized? Which tags does it use?**

Four XML-tagged prompt blocks make up the guide, which lives in the `prompts` folder of Anthropic's archived repository `anthropics/riv2025-long-horizon-coding-agent-demo`. In order, they are:

- `<use_interesting_fonts>`, on typography
- `<use_interesting_themes>`, on design languages and color palettes
- `<use_animations>`, on micro-interactions and the page-load animation
- `<use_creative_backgrounds>`, on backgrounds that establish atmosphere

A short introduction comes before them. It says each block can be used to generate more interesting frontend outputs and asks Claude to use the prompts strategically to make the app look beautiful.